**Dispatch in Claude Cowork: current status**

Dispatch is a retired feature of Claude Cowork. While it existed, it was a limited beta that connected a person's phone to their computer: they messaged Claude from the phone, and Claude carried out the work on the computer. Anyone who asks how to start using Dispatch today should be told that it has been retired. Former users should also know that their Dispatch memory and chats don't move unless they choose to move them.